**Worked example: ordering the Main rivals table in asset-comps**

The asset-comps skill (anthropics/life-sciences, from Anthropic) has Claude build one Main rivals table that compares the subject drug asset with its Level 1 competitors, on a scale of Levels 1 to 4. Suppose the findings hold these hypothetical programs: Drug A (Level 1, approved), Drug B (Level 1, under FDA review), Drug C (Level 1, in Phase 2 trials in one country outside the US and EU only, approved nowhere for the indication), Drugs D and E (Level 1, same target, Phase 1), and Drugs F and G (Level 2, both first-line options).

The rows come out as follows.

1. The subject asset, taken from `subject_asset` in findings.json.
2. "Usual first treatment", a single row for Drug F that also names Drug G. The treatment remains at Level 2, and no other Level 2 drug enters the table.
3. Drug A, because approved drugs lead the Level 1 rows.
4. Drug B, which keeps its own row and paragraph because FDA review qualifies, as would EMA review or trials in the US or EU.
5. The single-country group row, naming Drug C with its company and stage.
6. The same-target group row for programs short of Phase 2, naming D and E.

Group rows are placed by their latest stage, and their cited figures move to the Pipeline table.

Five columns describe each row: stage with region and next milestone; efficacy with trial and population; safety; dosing and route; and timing. Timing is drawn from `timeline` in findings.json, so Drug B counts as ahead, level or behind on development alone, whatever its efficacy or safety. Each figure in a cell needs its own source link, as it would in prose.